**Choosing the number from past runs**

For a real-estate listing agent that gathers neighborhood details, a product manager proposes "ten steps maximum" because it sounds tidy. The developer has months of recorded tasks and no evidence for ten.

Any limit on tokens, calls or seconds in a Claude API task belongs above what healthy tasks need. Before setting one, the developer replays the candidate value against the records and counts two things: how many tasks it would have ended, and how many of those were answered right. If many correct tasks took more than ten calls, the cap is too low.

The chosen limit then goes through the eval, for two reasons. Pressure to finish, which comes from a signal the model can see, can cost quality. An enforced stop that fires, such as this call cap, costs an answer.